A `/claude-api hillclimb` search, run in Claude Code through the Claude API skill, needs two settings before its answer can be trusted. One is a held-out split: tasks the search never reads, where adoption is judged, so that a change fitting only the seen tasks gets caught. The other is repeating the baseline before the first change, which gives the adoption gate a noise bar. In Anthropic's measurements, identical runs of one starting configuration differed by several tasks.

```text
/claude-api hillclimb
```